**Shipments and returns compared in the AfterShip Post-Purchase plugin for Claude**

The AfterShip Post-Purchase plugin for Claude covers two subjects, shipments and returns. They differ in what a user can review and in the tools that the plugin's Claude marketplace listing names for them.

*What can be reviewed.* For shipments, chatting with Claude lets a user run searches, check delivery status, read tracking timelines, notice exceptions, and pull up a particular order. For returns, the review covers return and RMA (return merchandise authorization) details, which the listing says include refund progress, shipping status, returned items and outcomes. Status of shipping thus appears on both sides: as delivery status for a shipment, and as shipping status within a return's details.

*Shipment tools.* Five tools carry the word "shipment" in their names:

- `list_shipments`
- `get_shipment`
- `update_shipment`
- `retrack_shipment`
- `mark_shipment_status`

Two further tools concern options: `list_tracking_filter_options` and `get_field_options`.

*A feature named only for returns.* The plugin has tools for return allowlists and return blocklists, and no tool name pairs either kind of list with shipments. Each list has the same three verbs, add, list and remove. The allowlist set is `add_return_allowlist`, `list_return_allowlist` and `remove_return_allowlist`. The blocklist set mirrors it with `add_return_blocklist`, `list_return_blocklist` and `remove_return_blocklist`. That makes six list tools on the returns side, one more than the five tools named for shipments.